Henrik leaves Claude Code working through a long migration overnight. Some mornings he finds the turn ended early with "No response from API", and he has considered writing a wrapper script to restart it.

The message comes from the first-byte deadline, a time limit on waiting for the API to answer a streaming request with response headers. On connections where that deadline runs, Claude Code aborts an unanswered request when time is up and re-sends it, drawing on the retry budget (the number of retries allowed). By default, if the deadline fires on a re-send as well, the turn is over.

Henrik can change that default without a wrapper by setting `CLAUDE_CODE_RETRY_WATCHDOG`. With it set, Claude Code continues to re-send the unanswered request. The retry budget still caps those re-sends.